**First Ruby release with Claude 4, files, code execution and the MCP connector**

Four capabilities entered the Anthropic Ruby SDK on the same day, 2025-05-22: access to Claude 4 models, working with files through the Files API, the code execution tool, and the MCP connector. The release that carried them was anthropic-sdk-ruby 1.1.0. The 0.1.0 alpha and beta releases that came before it predate all four.